Whether a person handles litigation in-house, at a firm, or as a solo practitioner, the same Claude plugin is meant to fit the way that person works. These three settings are the ones named in the Claude marketplace listing for Litigation Legal, the plugin for litigation portfolio management and litigation work product.